# Code review: an MCP Inspector container on port 8080

The change under review starts the MCP Inspector's web UI from its Docker image on a different host port:

```bash
docker run --rm -p 127.0.0.1:8080:6274 ghcr.io/modelcontextprotocol/inspector
```

**Blocking: connects will fail with `403`.** The browser's origin becomes `http://localhost:8080`, which no longer matches the in-container port `6274`. One fix moves the container's own port so that both sides agree:

```bash
docker run --rm -e CLIENT_PORT=8080 -p 127.0.0.1:8080:8080 \
  ghcr.io/modelcontextprotocol/inspector
```

The other keeps the mapping and adds `-e ALLOWED_ORIGINS=http://localhost:8080,http://127.0.0.1:8080`.

**Good: the `127.0.0.1:` prefix is present.** The Inspector's backend spawns processes, so the port belongs on loopback unless network exposure has been chosen deliberately.

**On the author's question about turning authentication off for monitoring.** It is unnecessary. A Compose `healthcheck` or a Kubernetes probe can call `GET /healthz` on the web port without a token, and the reply is only `{"status":"ok"}`. `DANGEROUSLY_OMIT_AUTH` must stay unset on anything reachable by anyone but the person running it.

**On the author's question about adding a Docker health check.** The image already has a `HEALTHCHECK`, which probes the web UI at the address that `HOST` binds. If `INSPECTOR_TLS_KEY_PATH` and `INSPECTOR_TLS_CERT_PATH` are added later, the probe goes over `https`. Should this container be reused with `--cli` or `--tui`, which run no web server, the probe spots the mode in the container's arguments and reports healthy while it runs.